**Q: I'm new to agents. People say an agent with Claude's memory tool "gets better over time." What does that actually look like from one session to the next?**

It follows a two-step pattern. In the first session, a model such as Claude Sonnet 4.6 solves a problem and uses the memory tool (`memory_20250818`) to write down the pattern it found, as a file under `/memories`. In a later session, it applies that learned pattern immediately, so the work goes faster. A code review agent, for example, can record a debugging pattern from one review and recognize a similar bug in a future one. The improvement is specific to your tasks, and you avoid re-explaining the same context in every conversation.